At least 3 substantive community comments on the draft are needed before the Model Context Protocol (MCP) values doc lands in `docs/community/`, if that landing is to count toward the group's goals. The same threshold applies to the decision-recording convention: adoption alone is not enough, because it also has to be used for 3 or more recorded meetings. Both targets are six-month success criteria in the MCP Governance Working Group charter, set for 2027 Q2 assuming a November 2026 approval.